A loan processor has a street address on an application and needs to find the matching property before anything else can move. Cotality's MCP server, a property data listing in the Claude marketplace, has two lookup tools, and both carry the `clip-` prefix:

```
clip-find_property_by_address
clip-find_property_by_clip
```

The names differ in what the search goes by. `clip-find_property_by_address` finds a property by its address, which is what the processor has in hand. `clip-find_property_by_clip` is named for finding a property by "clip" instead. Of the server's 21 tools, these two are the only ones whose names use "find"; the other nineteen use "get". Cotality's listing names looking up ownership and property characteristics for specific addresses as an example use, and it sends users to its support or sales team for access.